**With header-only injection on my Managed Agents vault credential, the agent can't misuse the key anymore, correct?**

Not correct. Header-only injection lowers exposure, because request bodies are often assembled from content the agent reads, which makes a key placed there more exposed. Sandbox code can still use the key against every host the credential allows. Also confirm that you really have header-only. In Claude Managed Agents (beta), creating an environment variable credential without `injection_location` turns on both header and body injection, and an update alters only the fields you send. Spell out both fields each time:

```json
{"header": true, "body": false}
```

Do this after verifying that the service takes its key from a header.